**How to register an OIDC issuer for workload identity federation on the Claude API**

Workload identity federation lets an organization's workloads present a JWT signed by an external identity provider in an RFC 7523 jwt-bearer grant. Anthropic has to trust that provider first, and you establish the trust with the Create Federation Issuer endpoint, `POST /v1/organizations/federation_issuers`.

1. Get an OAuth access token with the `org:admin` scope. Run `ant auth login --scope org:admin`, or obtain the token through a workload identity federation rule. An Admin API key is not accepted on this endpoint.
2. Choose a `name`. It is a slug of lowercase letters, digits and hyphens, between 1 and 255 characters long. No other issuer in the organization may have it, and a duplicate returns HTTP 409.
3. Set `issuer_url` to the provider's `iss` claim value.
4. Send the request. Only `issuer_url` and `name` are required in the body. You can add `check_jti`, `jwks` and `max_jwt_lifetime_seconds`, and the `anthropic-version` header is optional too.

```bash
curl https://api.anthropic.com/v1/organizations/federation_issuers \
    -H 'Content-Type: application/json' \
    -H 'anthropic-version: 2026-10-21' \
    -H "Authorization: Bearer $ORG_ADMIN_OAUTH_TOKEN" \
    -d '{
          "issuer_url": "https://token.actions.githubusercontent.com",
          "name": "github-actions"
        }'
```

Here `$ORG_ADMIN_OAUTH_TOKEN` is a shell variable that holds the token from step 1.

This request leaves out `jwks`, the field that says how Anthropic obtains the issuer's signing keys, so the issuer uses OIDC discovery. To get keys another way, set `jwks.type` to `explicit_url` for a fixed JWKS (JSON Web Key Set) URL, or to `inline` for a static key set.

A successful call returns a `FederationIssuer` object whose `type` is `"federation_issuer"` and whose `id` is the issuer's tagged ID.